The RTMS bot flow in the partner-built Zoom plugin's guide (Anthropic's knowledge-work-plugins repository) has six steps for a Real-Time Media Streams bot. First, RTMS is triggered. Second, the bot waits for the `meeting.rtms_started` webhook. Third, it connects the signaling WebSocket with an HMAC handshake. Fourth, it connects the media WebSocket and subscribes to streams. Fifth, it processes the media data. Sixth, it monitors the connection mid-stream.